Inside anthropics/claude-code-playground, a GitHub repository maintained by the Anthropic DevRel team, the `claude-code/` directory is divided into five subdirectories:

```
claude-code/hooks/
claude-code/claude-md/
claude-code/settings/
claude-code/workflows/
claude-code/mods/
```

Each of the five holds one kind of Claude Code setup. The contents are personal setups from people on the team, shared as-is, and the directory's README says they are not recommendations.